`FATAL: no agent or environment ID` is the error that the claude-quickstarts Slack × Claude Managed Agents bridge gives when it lacks one or both IDs. Either `ant apply agents environments` has not run in the bridge directory, so no `claude-lock.json` sits beside `package.json`, or it stopped partway and the lockfile lacks one of the two IDs. Running it from another directory leaves the lockfile there instead. The fix is to run it again from the bridge directory and read any error:

```bash
ant apply agents environments
```